`iq_conversation:write` and `iq_conversation:write:admin`, two Zoom classic OAuth scopes, are not limited to write operations despite their names. The Zoom plugin's `classic-scopes.md` reference in anthropics/knowledge-work-plugins also lists five read APIs for Zoom IQ under each of them: List conversations, Get conversation information, Get conversation interactions, Get conversation content analysis, and List scheduled meetings. These sit next to the APIs that add, update, upload and delete.